Marcus generates product descriptions for a furniture shop with the Claude API, then reads each one himself against a checklist of tone and length rules. He would like the checking to be part of the app.

The evaluator-optimizer pattern matches this need. It is a workflow pattern, where a workflow is a series of calls to Claude through predetermined steps, and it has two roles. The producer takes input and creates output. The grader evaluates that output against some criteria. For Marcus, the producer is the step that writes a description from the product details, and the grader is the step that measures the draft against his checklist. A draft that the grader doesn't accept returns to the producer with feedback. The pattern is only a recipe, so Marcus still has to write the code that implements both roles.